**Q: I've been poking around the Browser pane in Claude Desktop's Code tab for a switch that decides whether Claude can use that browser, and I can't find one. Where is it?**

Look in the app's settings. The setting is called **Let Claude use the built-in browser**, and you turn it on or off in **Settings > Code** or **Settings > Claude Code**.

The Browser pane's **⋯** menu, where you may have been searching, holds other browser options, such as **Keep cookies**, which controls whether cookies survive after you quit Desktop, and **Clear browsing data**, which clears the Browser's saved data.